**Q: How do I know whether ultrareview's comment actually made it onto my PR?**

Claude tells you when the post finishes. With ultrareview, Claude Code's research preview cloud code review (`/code-review ultra`), posting findings to a `github.com` pull request on v2.1.227 or later ends in one of three outcomes:

- **Posted**: the comment went up, and Claude gives you a link to it.
- **Already posted**: an earlier post of the same review put the comment on the PR, so Claude links you to the pull request and doesn't post a second time.
- **Failed**: Claude explains why. The findings remain in your terminal, so you can post them by hand.